Triaging a new matter against house standards requires knowing those standards first: triage thresholds, materiality and the settlement ladder, along with the conflicts method, the outside counsel bench and the stakeholders to loop in. The litigation-legal plugin in Anthropic's claude-for-legal repository keeps them in a practice profile, `~/.claude/plugins/config/claude-for-legal/litigation-legal/CLAUDE.md`. A second file, the matter log `matters/_log.yaml`, shows whether a new matter's name-derived slug is already taken. Both are read as context by the `/matter-intake` skill.